**Q: I read about the Claude Mythos 5 launch on August 21, 2026, and came away thinking it went live in third-party cyber defense tools that same day. A colleague says I've got that wrong. Have I?**

Your colleague is right. Anthropic's August 21, 2026 changelog entry said Claude Mythos 5 was "coming soon" to partners' cyber defense tools, which put partner availability in the future as of that date. The stated reason for bringing it to those tools was so that security teams "can work where they already do." What was available on August 21, 2026 was Mythos 5 in Claude Security, offered in public beta to security teams on Claude Enterprise plans.